# Decision guide: spend enforcement settings for a Claude apps gateway

**Do you need spend limits at all?** If so, add the optional `admin` section to `gateway.yaml`. It switches on per-developer spend enforcement for `/v1/messages` and enables `/v1/organizations/spend_limits`, an endpoint that mirrors Anthropic's public Admin API.

**Which cap should bind a developer who is in several capped groups?** Leave `admin.group_limit_mode` at its default, `min`, to enforce the most restrictive cap. Choose `max` to enforce the least restrictive. Enforcement and the `/effective` endpoint both follow this field.

**Should a group share one total?** Use a pooled budget, one monthly limit that the whole group spends against. Add `pooled_budget` to the request that sets the group's monthly cap, for example `"pooled_budget": {"amount": "500000"}` for $5,000. The request still includes the group's `scope`, `"period": "monthly"`, and `amount`, which continues to be the cap for each individual member.

**Whose pool pays first when memberships overlap?** `admin.pooled_conflict_rule` answers this and requires v2.1.319 or later.

- Keep `default_order`, the default, if the largest limit should go first. Equal limits are tried in ascending group-name order.
- Pick `priority_list` if particular groups should go first. The gateway tries the groups in `pooled_priority_order` in list order, then the other groups' budgets by group name.

**What should happen when Postgres is down?** The `enforcement` block decides. The default, `fail_closed_on_error: false`, fails open and keeps inference up. Setting `true` fails closed, which blocks over-cap developers and also everyone else while the store is unreachable, and it requires an `admin:` block.

An organization that wants the more generous cap, a chosen pool order, and strict behavior in an outage would write:

```yaml
admin:
  group_limit_mode: max
  pooled_conflict_rule: priority_list
  pooled_priority_order: [eng-platform, eng-all]
enforcement:
  fail_closed_on_error: true
```